**The risk in an unpinned toolset**

"Unpinned" describes a Model Context Protocol (MCP) server tool list that has not been fixed for a conversation on the Messages API's MCP connector (beta). Because the server can change its tools at any time, the list can differ from one turn to the next. If it does change, the following request can fail the prefix check on thinking blocks, and the API returns a 400 error. Pinning, available with the `mcp-client-2026-09-15` or `mcp-client-2026-11-21` beta header, keeps a server-side change from altering what Claude receives.